**Can I pass a timeout when a dynamic workflow run starts? I'd like mine capped at two hours, and I assume the clock stops during a pause.**

Neither part works that way in Claude Managed Agents (beta). A run's lifetime is 24 hours by default, and your code has no way to set it. Only the agent can give a run a shorter lifetime. A run that outlives its lifetime ends with `result.error.type: "timeout_error"`.

As for the clock, a pause might not stop the lifetime from passing. Runs pause when the session reaches its budget, for example, and a run that stays paused can end with `timeout_error` without ever resuming. If you still want a paused run's work, don't count on the pause to preserve its remaining time.